**If a call gets retried while Claude is recording an expense in Orla, I'm assuming I won't end up with the expense twice. Correct?**

Correct. Every write made through the Orla connector for Claude takes an idempotency key, an identifier that marks a repeated call as the same request. Orla states the effect directly: a retried call cannot become a second transaction. The key applies to all four kinds of write that the connector makes, which are recording a transaction, correcting a transaction's category, payee or note, setting a budget's limit, and recording a shared expense.